Client-side fallback is the approach in which the application itself retries a request that Claude Opus 5.6 refused, sending it to another model. It can be built on the SDK middleware or on retry logic that the developer writes. Fallback credit, a beta feature, applies to the permitted fallback models, which for Claude Opus 5.6 are `claude-opus-5-5`, `claude-opus-5`, and `claude-opus-4-8`.